A systems administrator at a print shop wants to handle PDFs from a terminal, without writing Python, and wonders which programs to look for on the server. Anthropic's pdf skill covers this case. A skill is a folder of instructions, scripts and resources that Claude loads for specialized tasks, and this one lives at `skills/pdf/SKILL.md` in the GitHub repository anthropics/skills.

Its guide covers four command-line tools:

- `pdftotext`, from poppler-utils, extracts text.
- `pdfimages`, also from poppler-utils, extracts images.
- `qpdf` merges files, splits out pages, rotates pages and removes passwords.
- `pdftk` merges, splits and rotates, and the skill marks it "if available".

Two of the four come from poppler-utils, so that package covers both text and image extraction. The qualifier on pdftk means the skill does not assume every machine has it.